**I use a workflow automation tool that runs on Claude. Is there a way to pay for my own Claude usage there without handing over my API key?**

Yes, if the tool supports linked billing on the Claude Platform, which Anthropic introduced in beta on November 17, 2026. Linked billing lets third-party platforms, such as coding agents and workflow automation tools, have their end customers pay for Claude API usage without sharing an API key. As the end customer, you keep your existing Anthropic billing and set your own spend limits. The tool has to add support on its side first, so the option appears only on platforms that offer linked billing.